An intern at a ski-resort booking company is asked to write the checklist for moving a trail-report generator from Claude Models on Google Cloud (Google managed) to Claude Models on Google Cloud (Anthropic managed), the Claude API run by Anthropic. The first draft has one line: "swap the library."

The full migration has more steps:

1. Complete account setup.
2. Grant `roles/claude.user` to every identity that calls the new offering, and set the project and workspace ID as environment variables.
3. Install the SDK package that provides the new client.
4. Replace the import and the client, such as `AnthropicVertex` with `AnthropicGoogleCloud` in Python.
5. Check model IDs and features.
6. Run a test request, then the real code.

Rate limits get reviewed before production traffic moves. Any workload that relies on a zero data retention (ZDR) arrangement waits until the data retention terms are checked.